Entering transport URLs by hand for every server, having no automatic way to see which servers a domain hosts, and being unable to crawl, index or configure in advance because runtime discovery depends on a configured transport and a live connection: these were the three Model Context Protocol problems listed in SEP-2127 (created 2026-01-21). The proposal answered them with structured documents that provide static server information without a connection, known as MCP Server Cards.